**Reading the full exchange behind a Claude Tag task**

A data team got an odd figure from Claude Tag, and the analytics manager wants to see exactly what was asked, which tools Claude called and what came back. So far she has been collecting screenshots from teammates.

Session transcripts give her that record. An organization on the Enterprise plan that has the Compliance API enabled can list Claude Tag sessions and read their transcripts through the API. A transcript includes the text of the prompts, Claude's responses, and the tool calls with their results, so she can follow the figure from the request to the tool output behind it.

Both conditions must hold: the Enterprise plan and an enabled Compliance API. Transcripts are read through that API, while the **Activity** page in admin settings has tabs only for scheduled work, memory and network events.